**Years of habit tell me keys shouldn't be tied to any account, so "Not linked" looks like the clean choice in the Claude Console. Am I right?**

Not for new work. In the **Create key** dialog, **Linked account** sets who a Developer API key acts as when it calls the Claude API. Selecting **Not linked** creates a legacy workspace key, and that type shouldn't be used for new integrations.

You have two other options. Choosing your own name, marked **(you)**, creates a personal key that acts as you. Choosing a service account creates a service account key, though only organization admins can pick one. If the goal is a key that doesn't act as an individual, a service account key does that without using the legacy type.